**Extending what Claude can do through an MCP server**

Suppose you are building a Model Context Protocol (MCP) server and your goal is to let Claude do something more, such as execute code. Because the new capability is for the model, the model should be the one that decides when to use it. Of MCP's three core server primitives (tools, resources and prompts), the one that fits this goal is the tool, since Claude controls tool calls and works with their results.